`usage.server_tool_use.web_search_requests` is the search counter in a Claude Messages API response. When the request included the web search tool and Claude used it, this field gives the number of searches. It is nested under `server_tool_use` in the same `usage` object that reports `input_tokens` and `output_tokens`. The response below made one search while consuming 6039 input tokens and producing 931 output tokens.

```json
"usage": {
  "input_tokens": 6039,
  "output_tokens": 931,
  "server_tool_use": {
    "web_search_requests": 1
  }
}
```